**No monitor on the server, so what is Claude taking screenshots of?**

*I'm new to Linux graphics and curious how the Claude computer use tool sees anything on a machine without a screen.*

The screen is virtual. In the computing environment for computer use, a virtual X11 display server, using Xvfb, renders the desktop interface. Claude receives that rendering as screenshots and controls it through mouse and keyboard actions. A separate piece, the desktop environment, supplies what appears on the display: a lightweight UI running on Linux, with Mutter as the window manager and Tint2 as the panel. Its purpose is to give Claude a consistent graphical interface to interact with. So Xvfb is the display, while Mutter and Tint2 make up the desktop shown on it.